`created_at` is the wrong field to filter on when polling Anthropic's Safety Cases API, a beta part of the Compliance API. A filter on it has two gaps. It misses a Safety Case that closes, or that gets a Safety Notice (a message from Anthropic), after your job first read the case. It can also miss a Safety Case that is new. Filter on `updated_at` instead, by sending the largest value read so far as `updated_at[gte]`.